**We pointed both Sealed Safety Data and transcripts at one bucket. `slab/` is filling up nicely, so can I tick off the whole storage setup?**

Only part of it. In an Enterprise Frontier Safeguards (EFS, in beta) customer-owned bucket, new objects under `slab/` show one thing: Sealed Safety Data arrives. They say nothing about whether Transcripts or Safety Cases arrive. There's a second limit if the bucket is shared. When another workspace already sends data to it, fresh objects don't show that the storage change on this workspace took effect. In that situation, ask your Anthropic account team before you send real traffic to the newly switched workspace.